**versioning-and-compatibility.md for the Zoom Meeting SDK Unreal wrapper**

`../unreal/references/versioning-and-compatibility.md` is the file that the Zoom plugin for Claude names for "known contradictions and lag risks" concerning the Unreal wrapper of the Zoom Meeting SDK. The link appears, in that relative form, as the last item of practical guidance in `skills/meeting-sdk/references/unreal.md`. That pointer file belongs to the plugin's Meeting SDK skill, in the `partner-built/zoom-plugin` directory of Anthropic's `knowledge-work-plugins` GitHub repository.